Disconnecting the clusters and hosts of a Claude Enterprise MCP tunnel, with no way to reverse it, is the effect of archiving the tunnel. Ask someone with the Owner or Primary Owner role to do this in claude.ai. From **Organization settings > Tunnels**, they go to the tunnel's own page, open the three-dot menu at the top, and choose **Archive**.